When each step of a task waits on the result of the step before it, traditional tool calling adds round trips through the model as the chain grows. A program can carry such a chain itself: it loops over tool calls, keeps intermediate state between them, and decides the next call from earlier results. Having Claude write that program and run it in the code execution environment cuts many sequential API round trips down to fewer calls. The Claude API feature that does this is Programmatic Tool Calling (PTC).